`~ManagedWrapper()` is the destructor in the C++/CLI IDisposable pattern of the Zoom plugin's Windows Video SDK guide. It first tests the `m_disposed` flag. If the object hasn't been disposed yet, it runs the finalizer's cleanup logic through `this->!ManagedWrapper()`, sets `m_disposed` to true, and calls `GC::SuppressFinalize(this)`, since the finalizer is no longer needed at that point.

```cpp
~ManagedWrapper() {
    if (!m_disposed) {
        this->!ManagedWrapper();  // Call finalizer logic
        m_disposed = true;
        GC::SuppressFinalize(this);  // No need for finalizer now
    }
}
```